A developer at a recruiting firm has a Zoom App open in both the main window and an interview call. Preferences changed in one copy need to reach the other.

A Zoom App can run a main client instance and a meeting instance simultaneously, and the Zoom Apps SDK reference in the partner-built Zoom plugin (Anthropic's knowledge-work-plugins repository) shows how to sync them. Both instances call `connect()` and listen for `onConnect`. Data goes out through `postMessage()` and arrives in an `onMessage` listener, which parses `event.payload` with `JSON.parse`:

```javascript
// Both instances call connect()
await zoomSdk.connect();

zoomSdk.addEventListener('onConnect', (event) => {
  console.log('Connected to other instance');
});

await zoomSdk.postMessage({ type: 'settings', data: mySettings });

zoomSdk.addEventListener('onMessage', (event) => {
  const { type, data } = JSON.parse(event.payload);
  if (type === 'settings') {
    applySettings(data);
  }
});
```

The `type` field lets the receiver recognize a settings message before applying `data`.